Oskar is writing a year-end cleanup job in Rust and assumed that every organization resource could be cleared out with the same call. He cannot find `delete` on workspaces.

The Anthropic Rust SDK uses three different verbs under `client.organization()`. Federation rules, service accounts and workspaces have no `delete` method. They have `archive`, which sends `POST` to the resource's `/archive` path, for example `/v1/organizations/workspaces/{workspace_id}/archive`, and returns the resource itself: `FederationRule`, `ServiceAccount` or `Workspace`. Invites do use `delete`, as in `client.organization().invites().delete(...)` with `InviteDeleteParams`. Organization users and workspace members use `remove`, with `UserRemoveParams` and `MemberRemoveParams` respectively. Both `delete` and `remove` send an HTTP `DELETE`.

For his workspaces, Oskar calls `client.organization().workspaces().archive(...)` with `WorkspaceArchiveParams` and awaits a `Workspace`.